Claude Security, Anthropic's scanning product powered by Claude Mythos 5.1, can read Git history, trace data flows, and understand business logic in order to find real vulnerabilities and generate real fixes, according to Anthropic. The company contrasts this with traditional security tools, which it says often use rule-based pattern matching. That method catches known vulnerability patterns, but Anthropic says it can produce high false positive rates and miss complex issues.